A tester for a theme park's guest app files a bug: asked how much motion sickness medicine a six-year-old can take, the Claude Opus 5.6 assistant gave no amount. The app offers Claude no way to search the web.

That reply is intended. The system prompt contains Anthropic's medication dosing block, which ties a child's over-the-counter dose to the product's label. Without web search, Claude gives no dose and points the person to the label's dosing chart, a pharmacist or the child's doctor. The Claude Opus 5.6 and Claude Fable 5.2 blocks share this sentence:

```text
If web search is not available or Claude can't find the label, Claude doesn't give a number from memory and instead points the person to the label's dosing chart, a pharmacist, or the child's doctor.
```

Adding the web search tool would let Claude check labels, with extra latency and search costs. Under these two blocks, the referral still appears whenever Claude can't find the label.